**Pre-warming requests and non-zero `spawn-runner` exits**

A pre-warming request asks the `spawn-runner` hook in a Claude Code self-hosted environment to boot a standby runner ahead of any specific session. Because no session is attached, a non-zero exit from the hook has no session to fail. The orchestrator, the process that runs the hook, logs the exit locally only. Once the server-side lease set by `--expected-spawn-seconds` expires, the server requests the spawn again. Self-hosted environments are a public beta feature for Team and Enterprise plans.